**How big is the price jump from Claude Opus 5.6 to Claude Fable if I'm running everything as batches?**

It depends on the Fable version. Claude Fable 5.2 costs $4 / MTok input and $20 / MTok output in the Message Batches API (MTok means one million tokens). That is exactly double the batch price of Claude Opus 5.6, which is $2 / MTok input and $10 / MTok output.

The two earlier versions, Claude Fable 5.1 and Claude Fable 5, are both $5 / MTok input and $25 / MTok output, or two and a half times the Opus 5.6 rate. For a batch with one million tokens in and one million out, you'd pay $12 on Opus 5.6, $24 on Fable 5.2, and $30 on Fable 5.1 or Fable 5.